**Where do I cap how long the Anthropic access token lives for an Idira SWA workload? Is that the trust domain's TTL?**

The setting you want is `token_lifetime_seconds`, and it belongs on the Workload Identity Federation rule. Two tokens are involved. Idira Secure Workload Access (SWA) issues a JWT-SVID, the workload's identity token, whose lifetime is configured by the trust domain's `jwt.token_ttl`. Your workload exchanges it for an Anthropic access token to call the Claude API, and the rule field limits how long that access token lasts. This fragment of a rule sets 600 seconds:

```json
{
  "token_lifetime_seconds": 600
}
```

Keep `jwt.token_ttl` at `3600` seconds or less as well, because Anthropic rejects longer-lived JWT-SVIDs by default.